**Geo-uniform rosters**

"Geo-uniform" is the rule that multiagent rosters must satisfy in Claude Managed Agents. It concerns `inference_geo`, the field in each agent's `model` object that pins the geography serving its model requests. The coordinator agent's pin and the pin of every member on its roster must all hold the same value, or all be unset. A coordinator pinned to `"us"` with a member pinned to `"global"` breaks the rule, and so does a mix of pinned and unpinned agents.